**A service account address arrived in a message: should it be used?**

An address sent by email or chat should never be granted access to a Google Cloud KMS key during customer-managed encryption key (CMEK) setup for Claude. The grant goes to exactly one principal, Anthropic's service account, so the entry in the grant should be compared against this address:

```text
anthropic-cmek-client-us@gcp-anthropic-cmek-clients.iam.gserviceaccount.com
```